`max_content_tokens` caps how much content is fetched by the web tools in Claude Managed Agents (beta). It is one of five settings for `web_search` and `web_fetch` on the toolset `configs` entry:

- `enabled` turns a tool on or off.
- `allowed_domains` and `blocked_domains` limit which sites can be reached.
- `user_location` localizes search results.
- `max_content_tokens` sets the fetch cap.

One more restriction comes from outside the toolset. If the environment uses `limited` networking, its `allowed_hosts` also applies to both tools.